Drafting a grant application, a principal investigator wants to reassure reviewers that his newly designed protein will not provoke an immune response. He considers writing that it resembles the body's own proteins.

The Binder Gauntlet skill, in the anthropics/life-sciences repository, rules that wording out for Claude: "Never describe a de novo sequence as "human-like"". Its developability reference names two computable levers for immunogenicity. One is epitope density, reported as predicted HLA class II strong binders per 100 residues when a predictor is installed and licensed where required. The other is aggregation risk. The reference states that the decisive assays are in vitro, namely MAPPs and donor T-cell assays.

The investigator can report the computed epitope density beside reference proteins run identically, describe the aggregation flags, and present MAPPs and donor T-cell assays as the experiments that decide the question.